**Q: A colleague mentioned "saved environments" in Claude Desktop's Code tab. What are they, and why don't I see any for my local folders?**

A saved environment is an entry in the environment selector, the control where you choose where Claude runs. The entry records that location so you can start later sessions in the same place. If it's a local or SSH environment, it also holds the folders Claude works in.

Saved local and SSH environments belong to the Code tab's current layout. When they're missing, check which layout you have and how to get the current one. One sign of the earlier layout is that a new session shows the environment above the prompt box instead of under it; that layout has no saved local environments.